A managing director at a boutique advisory firm wants to know whether Claude has a ready-made add-on for her team's kind of work, which runs from researching clients and markets to preparing slides, analyzing numbers and keeping deals moving. The Claude marketplace lists one for this field: the Investment Banking plugin, at claude.com/marketplace/plugins/investment-banking.

Its listing describes it as "Investment banking productivity tools: client and market insights, deck creation, financial analysis, and transaction management". Those four areas match the work she named. Client and market insights cover the research, deck creation covers the slides, financial analysis covers the numbers, and transaction management covers the deals in progress. To get the Investment Banking plugin, she opens its marketplace page and selects the "Add to Claude" link, which opens in a new tab.